**Q: With programmatic tool calling, I assume Claude still sends five `tool_use` blocks and just batches them. Correct?**

That isn't how it works. In ordinary tool use on the Claude API, a five-step chain means five roundtrips, each a `tool_use` request from Claude followed by a `tool_result` with the output. Programmatic tool calling replaces that sequence with a single code block. Claude writes one script, Anthropic's code execution sandbox runs it, and the script calls all five functions from within the sandbox.

The benefit for context is that the intermediate results never enter the conversation history, so those outputs don't accumulate in the window. It fits chains of tool calls that can run as a single script.